**How big is the Zoom Number Management API?**

According to the Number Management reference in the Zoom plugin for Claude (in Anthropic's `anthropics/knowledge-work-plugins` repository), it has 28 endpoint operations spread over 17 path templates. The operations are grouped under 6 tags. SMS Consent is the largest with 8 operations, followed by Phone Numbers with 6 and Cloud Peering Provider Exchange with 5. Setting and SMS Campaigns have 4 each, and Phone Plan has 1. Operations outnumber path templates because one path can accept several HTTP methods: `/number_management/peering_numbers`, for instance, takes GET, POST, PATCH and DELETE.